**Q: I'm new to purchasing. We asked for alternate quotes on a part, and it turns out only one supplier is qualified to make it. How is the Claude for Manufacturing supplier-quote-request skill supposed to treat that?**

As a result in its own right. The skill directs Claude to flag a single qualified supplier loudly, with the reasoning "That is the finding."

There is a worse case. When the implicated supplier, meaning the one a quality finding points to, is also the only qualified source, the skill calls it the most serious version of single-source risk. Claude is told to state that first, ahead of the RFQ package. The single-source finding is internal: it stays outside the delimited package that suppliers receive.